The raw response from the Claude API clearly contains a property that the Go struct has no field for. The developer of a beekeeping journal app needs that value today and is about to rewrite the call with a hand-built HTTP request.

The Anthropic Go SDK keeps such data. Every response struct has a `JSON` metadata field, and within it an `ExtraFields` map collects any property in the JSON response that the struct does not specify. This helps with API features that the SDK does not include yet. Index the map by the property's JSON key and call `.Raw()` on the resulting `respjson.Field`:

```go
body := res.JSON.ExtraFields["my_unexpected_field"].Raw()
```

In this line, `res` is the response and `my_unexpected_field` stands in for the real key. The result is raw JSON, which the app can decode itself.